The Microsoft 365 connector can supply Claude with a full file on request, a capability Anthropic described in the changelog entry "Request full Microsoft 365 files." This applies only in Claude apps that can save files. Once Claude has asked for the full file, it works from a copy of that file, and the copy is saved in the session.